An IT or DevOps team that wants the same Claude Code instructions to reach every user in the organization places a file at a system path. Windows uses `C:\Program Files\ClaudeCode\CLAUDE.md`, Linux and WSL use `/etc/claude-code/CLAUDE.md`, and macOS uses `/Library/Application Support/ClaudeCode/CLAUDE.md`. Security policies, compliance requirements and company coding standards are the kinds of material that go there. This broadest scope of CLAUDE.md file is known as managed policy.